**Q: My skill discovery crawls forever on big repos. How do I keep an Agent Skills scan under control?**

Three practical rules help when your agent searches for subdirectories containing a `SKILL.md` file. First, skip directories that won't contain skills, such as `.git/` and `node_modules/`. Second, you can respect `.gitignore` so that build artifacts aren't scanned; this rule is optional.

Third, set reasonable bounds on the traversal to prevent runaway scanning in large directory trees. Example values are a maximum depth of 4-6 levels and a maximum of 2000 directories. Those numbers illustrate reasonable limits and are not mandated values. Discovery runs at session startup, when the agent finds the available skills and loads their metadata.